Five kinds of work cause a web best-practices skill to switch on by itself in a coding agent: web UI, layout, scroll/motion features, performance optimization and Web APIs. Direct invocation by the user is available as well. The skill that behaves this way is Modern Web Guidance, listed as a plugin in the Claude marketplace.